**Q: What comes in the Allium plugin for Claude?**

A: The marketplace listing for Allium, a plugin that queries blockchain data, shows ten items in three groups. The first group has six components: `allium-investigation`, `bridge-analysis`, `dashboard-design`, `data-matching`, `dex-analysis` and `explorer-visuals`. The second group is a single command, `/allium-query`, which answers a blockchain data question with SQL against Allium. Three agents make up the last group: `dashboard-builder` creates or updates Allium Explorer dashboards from existing queries, `docs-expert` handles questions about Allium itself, and `sql-expert` writes, debugs or optimizes SQL against Allium's blockchain data.